**Q: Does IDC's Claude marketing assistant publish content by itself? I got the impression that it's fully automated.**

It doesn't. According to Anthropic's October 28, 2026 article, IDC's content marketing team built an assistant in Claude that drafts much of its marketing content, and people handle the final steps. The assistant optimizes the content for search and AI answer engines (SEO/AEO), and it checks the content against buyer personas and IDC's own research. After that, the team edits, proofs and publishes the work. The article said that this lets the team publish content faster than it could on its own.